# Briefing: Why Financial Firms Say They Adopted Claude

**Subject.** Claude for financial services, Anthropic's offering for institutions in banking, insurance, asset and wealth management, and fintech.

**Anthropic's stated purpose.** According to Anthropic, Claude helps leading financial institutions improve how they serve clients and markets and how they manage risk.

**Citi.** Citi chose Claude as part of its AI-powered Developer Platform. It gave three grounds for the choice:
- Claude's advanced planning and agentic coding capabilities
- its focus on safety and reliability
- its compatibility with Citi's workloads

**Carlyle.** Carlyle adopted Claude as a key part of its AI technology stack. The reasons it cited were strong coding capabilities, agentic reasoning, and continual advances in both the underlying models and key features. On breadth of use, Carlyle said, "Claude is a core tool for delivering value across our firm from investing to operations to portfolio management."

**An investment team using Claude for Excel.** Another customer quoted on Anthropic's page said that its investment professionals live in data and analytical models and that Claude for Excel meets them there. Its analysts build and update coverage models with the product, separate signal from noise, and pressure-test their work. The customer described the result as "a step-change in efficiency."

**Points of overlap and difference.** Coding appears in the reasons given by both Citi and Carlyle, and both use the word "agentic," Citi for coding and Carlyle for reasoning. The scope that each describes differs: Citi's statement is about a developer platform, Carlyle's spans the firm, and the Claude for Excel customer's concerns analysts and their models. None of these three statements names a Claude model version.